Phase 1 of the Canopy build plan, Shared Contract, must be done with no other code before it. In Anthropic's archived repository anthropics/riv2025-long-horizon-coding-agent-demo, the plan has the agent write Zod schemas in `shared/src/schemas/` (common, project, issue, sprint, board, comment, search), `z.infer<>` types in `shared/src/types.ts`, and the route map in `shared/src/endpoints.ts`. The file `shared/src/index.ts` re-exports schemas, types and endpoints. Verification is:

```bash
cd shared && npx tsc --noEmit
```

The commit message is "feat: add shared API contract with Zod schemas".